**Does the hard-delete protection cover the whole EFS bucket?**

*I saw `NobodyHardDeletesSlabVersions` in the bucket policy and took it to mean that no role can permanently delete anything.*

It covers `slab/` only. In a customer-owned Amazon S3 bucket for Enterprise Frontier Safeguards (EFS, in beta), that statement denies `s3:DeleteObjectVersion` under `slab/`, and the policy has nothing like it for other prefixes. Some of the bucket's roles can delete permanently elsewhere:

- The media-erasure role can permanently delete object versions under `media/`.
- The transcripts and review roles can permanently delete Transcripts, Safety Cases, summaries and Safety Notices.

Your team's responses are the exception: the transcripts and review roles can't permanently delete those.